Consider a developer writing a wrapper around Claude API calls who finds a handy public helper inside the client library, one that is not documented or intended for outside use. The wrapper works today, but it could stop working after a minor update, with no major version to warn of the change. The helper falls under an exception in the Anthropic C# SDK's versioning policy, which allows technically public internals to change incompatibly in minor releases of the `Anthropic` package.